**Q: I saw something called Cashfree in the Claude marketplace. What is it supposed to do?**

Cashfree is a connector listed on the Claude marketplace at claude.com/marketplace/plugins/cashfree, where it carries the tagline "Your All in One AI Assistant." It connects Claude with Cashfree so that you can manage your payments ecosystem through natural conversation. The listing has an "Add to Claude" button and names the tools the connector offers, such as create_order, create_refund and get_next_settlement_date. According to the listing, you can reach merchant dashboard data from a conversation with Claude without jumping between tools or dashboards.